A growing backlog and a stuck worker are separate problems, and the queue statistics of self-hosted Claude Managed Agents (beta) report each in its own field. For backlog alerts and fleet sizing, count the items no worker has claimed, which is `depth`. For a worker that claimed an item and never acknowledged it, look for a sustained non-zero count of claimed but unacknowledged items, which is `pending`. That second number normally hovers near zero, since worker helpers send the acknowledgment before they start processing.